**Q: We've run a big batch of prompts through the k12-teacher-skills rubrics. Is one overall pass percentage a good way to report the results?**

It can hide problems. Criteria in the evaluation rubrics of the GitHub repository anthropics/k12-teacher-skills score independently, so each result carries its own information. A failing `R2`, for example, tells you something specific about cognitive demand, which is more than saying the output is "bad." The evals README warns that aggregate pass rates can mask meaningful gaps. It suggests that, depending on your situation, you consider tracking per-criterion pass rates across a prompt suite instead of relying on aggregate scores. In practice that means reporting how often each criterion ID passed across your prompts. The README frames this as something to consider, not as a requirement.